**A Claude connector for finance teams, controllers and CFOs**

Financial planning and analysis (FP&A) teams, controllers and chief financial officers (CFOs) are the three groups that one Claude marketplace listing says it was built for, specifically those who want their numbers at their fingertips. The listing belongs to the Datarails FinanceOS connector, which lets such users query and analyze their company's consolidated financial data by asking Claude questions in plain language.